**Deciding which tool calls an agent makes without asking**

A developer building an agent usually wants some tool calls to run unattended and others to be reviewed first. In the Claude Agent SDK, the unattended group is defined with permission modes and declarative allow/deny rules, and hooks offer a further way to control tool use. For the calls left over that require a decision, the developer writes a callback named `canUseTool`.